**What is the "guest policy," and what does `restrict` do?**

*Q: Hi! I'm new to running Claude in Slack. We sometimes invite outside contractors as guests, and I spotted a `guest_policy` setting. What is it for, and can I just change it?*

The guest policy is the Claude Tag setting that decides what Claude does while a Slack guest is present. With `restrict`, Claude doesn't answer while a guest is in a channel.

You can change it on a channel or on a workspace through the Claude Tag API, which is in beta and available to Claude Enterprise organizations only. Think about timing first. Changing a channel's guest policy can end Claude's running sessions in that channel. Changing a workspace's guest policy reaches further, since it can end running sessions in the channels that inherit it.